**Data retention exemption: a one-request test**

The data retention exemption, which a company can get through the Enterprise Frontier Safeguards (EFS, beta) application, allows supported Covered Models to run under Legacy zero data retention (Legacy ZDR). Covered Models are the Claude models that require data retention. One request confirms whether the exemption is active. Send it to a supported Covered Model, from a Legacy ZDR workspace, in an organization set to internal use. The call succeeds when the exemption applies and returns a data retention error when it doesn't. An unsupported model produces that error too.